**Our lab has a microscope, a liquid handler and a robotic arm. My understanding is that Anthropic's Model Hardware Standard lets an agent drive several of them at once, but we'd still need a person who knows the equipment supervising. Correct?**

Yes on both counts. The Model Hardware Standard (MHS), a shared specification for AI agents to safely operate physical devices, lets agents run several lab and manufacturing instruments in parallel. All three of your instrument types are among Anthropic's named examples. In the same Aug 27, 2026 announcement, Anthropic cautioned that Claude's spatial and physical reasoning has limits that still require expert oversight. MHS was released as a research preview, and access was by application.